**Build Errors Guide (zoom-meeting-sdk-windows)**

The Build Errors Guide, `troubleshooting/build-errors.md`, belongs to the zoom-meeting-sdk-windows skill in the partner-built Zoom plugin of Anthropic's knowledge-work-plugins repository. The skill states that the headers of the Zoom Windows Meeting SDK have dependency bugs that cause build errors. The guide gives the required include order and provides a fix for each of these when it is missing:

```
<cstdint>
AudioType
YUVRawDataI420
```